A podcast producer's prep tool confirms a guest's current job title without trouble, yet it runs out of lookups when asked to compare four guests' recent public positions. Its developer had allowed three lookups for everything.

That ceiling is the `max_uses` parameter on the web search tool in Claude's Messages API, and it limits the searches in a single turn. A question about one fact typically takes 1–3 searches. Comparative research, or research covering several entities, can take 10 or more. Three suits the job-title check and is too few for the comparison. Failed searches are also deducted from the allowance, so a tight cap leaves little room.

Because the setting sits on the tool entry in each request, the developer can send a larger value for comparison jobs:

```json
{"type": "web_search_20250305", "name": "web_search", "max_uses": 12}
```